**Can't find an unlink button in Anthropic's Verification Portal. We're reorganizing and want our Google Cloud project under a different Anthropic org.**

You can't do this yourself. Both unlinking a linked cloud account and moving it to another organization go through Anthropic, so contact your account team or Anthropic support at https://support.claude.com/en/articles/9015913-how-to-get-support. Revoking verification access isn't a workaround. Following **How to revoke** on the account's page removes the access that you granted in your cloud, but the account stays linked. On a Google Cloud project or an AWS account, revoking also stops you from refreshing the linked account until you restore that access. For future links, check the organization name at the bottom of the portal's sidebar before you start.